Either every piece of the work completes, or the default 10-minute cap on background work arrives and cuts the wait short. Those are the two usual ways the wait ends when Claude, in Claude Code's non-interactive `claude -p` mode, has left delegated work running after its turn. The ten minutes count from Claude's latest turn, and partial results from work stopped at the cap are discarded. This rule governs background subagents and workflows.